An auto repair shop's chatbot scans Claude's text for words like "checking" or "let me look" to guess whether it should query the parts catalog. The guess misfires often.

The Claude API gives an explicit signal. A response with `stop_reason: "tool_use"` means that Claude has determined a tool call is needed, and its `tool_use` blocks say which tool and with what input. A hand-written agentic loop tests that field, runs the tools, calls the API again and repeats for as long as the value returns. In Python, where `run_all_tools` is the shop's own helper that builds the `tool_result` blocks:

```python
while response.stop_reason == "tool_use":
    tool_results = run_all_tools(response.content)
    messages.append({"role": "assistant", "content": response.content})
    messages.append({"role": "user", "content": tool_results})
    response = client.messages.create(
        model="claude-opus-5-6",
        max_tokens=1024,
        tools=tools,
        messages=messages,
    )
```

Once `stop_reason` holds another value, the loop exits and the code reads the text block from the last response.